# Decision Guide: New Message or New Session?

After a `session.error` event in a Managed Agents session on Amazon Bedrock (beta API), a client either continues the same session with a new message or replaces the session. The error decides which.

**Continue with the next `user.message`** after `BetaManagedAgentsCompactionLimitReachedErrorObject`. No request failed: the context was compacted (summarized) the maximum number of consecutive times with no message or tool call from the model. As with a tool-use-limit error, the thread goes idle with `stop_reason: retries_exhausted`, and a child thread then terminates. With `async_tools` enabled it can stay `running` first, and a tool call waiting on the client can leave it idle with `requires_action`, unterminated.

**Fix the cause, then send a new message** after `s3_access_denied_error` or `s3_mount_error`. Both always carry `retry_status` `exhausted`. The new message retries the mounts and copies; messages already accepted are kept and must not be sent twice. Either error can end a running turn with `retries_exhausted`, while an already idle session keeps its stop reason with no `session.status_idle` following. One exception applies to `s3_mount_error`: if the sandbox stopped during a running tool call and the retry also fails, create a new session.

**Create a new session with another path, or change the sandbox,** for two errors that no retry clears:

- `mount_path_conflict_error` (always `exhausted`): the `mount_path` of an `s3_mount` or `s3_object` sits at, above, or under a mount the sandbox already holds. An `s3_object` placed under storage reserved for this one session, such as AgentCore session storage, does not count.
- `working_directory_error`: `working_directory` is missing and the user the tools run as may not create it. Its `path` holds that directory, or null if unidentified.